Spend went down after a change to a Claude-powered app, but the eval measurements show no trace of the effect the developer had predicted. In a cost-reduction search that change is turned down, even though it is cheaper. Something unexplained is driving the saving, and a confound of that kind will not hold once the app runs in production. The check that demands the saving arrive by the predicted route is the mechanism gate, which sits beside the quality band and the cost margin among the adoption gates.